**Which locks survive when their source is outranked**

When several admin sources deliver managed settings to Claude Code, one wins, and locks in a lower-ranked source work only in part. Restricting a developer's own permission rules and locking hooks both require the winning source by default, which affects `allowManagedPermissionRulesOnly` and `allowManagedHooksOnly`. Blocking allow rules and `additionalDirectories` from parent settings (those passed by the launching app) works from the lower source through `allowManagedPermissionRulesOnly`. Locking sandbox domains and read paths also works from there, through `allowManagedDomainsOnly` and `allowManagedReadPathsOnly`.